**Q: I'm new to the litigation-legal plugin in anthropics/claude-for-legal. My matter has a `history.md` and a `chronology.md`. Aren't those two names for the same timeline, which ought to be merged?**

No. In the in-house `--matter` mode of the plugin's /chronology skill, the two files are intentionally separate, and they serve different purposes. `history.md` is counsel's running log, which records decisions, updates, procedural milestones and internal strategy notes. `chronology.md` is the advocacy-facing timeline of facts. Some events can appear in both files, so their contents overlap, but the skill does not merge them.